Regular rotation, storage in a secrets manager and a dedicated key per collecting service are the recommended practices when an Admin API key pulls data from Claude Platform's beta Usage and Cost Analytics API. Rotation can be enforced for a Console Admin API key by giving it a key expiration at creation. A Claude Console organization that prefers short-lived tokens over any long-lived key has another route: a Workload Identity Federation rule with the `org:admin` scope.